**Repairing an odd-length UTF-16LE file in Claude Code**

A file can open with FF FE, the byte-order mark that identifies UTF-16LE text, and still contain an odd number of bytes. In Claude Code, the remedy is a shell command: tell Claude to use one to correct the length of the file. The message that points to this mismatch is `File starts with the UTF-16LE byte-order mark (FF FE) but has an odd number of bytes`.